TypeScript in the MCP specification

TypeScript is the language in which the Model Context Protocol (MCP) specification writes its message types. The choice is one of convenience, since TypeScript offers a clear way to describe data structures and types. These definitions are not executed as TypeScript code. They describe the messages, and the messages that MCP clients and servers actually exchange are JSON.